**Code review: downloading outputs from a self-hosted Claude Managed Agents session (Python SDK)**

The submitted code runs as soon as the session goes idle, and the caller deletes the session afterward. It targets a self-hosted server, where the Files API is in preview.

```python
for file in client.beta.files.list(scope_id=session_id, betas=betas):
    with client.beta.files.with_streaming_response.download(
        file.id, betas=betas
    ) as content:
        content.stream_to_file(file.filename)
```

**Uploads in the list.** The list holds your own uploads alongside the agent's outputs, and uploads can't be downloaded. Filter on `file.downloadable`.

**Local file names.** Two files can share a name, so saving to `file.filename` risks a collision. Save each output under `file.id`.

**Timing.** The server may not have stored the outputs when the session goes idle, and deleting the session removes them. Before this loop, wait for the outputs to sync and check for errors.

**Betas.** Passing `betas` on every call is right. The SDK should receive `self-hosted-files-2026-12-09` per call, never once on the client. Session calls add the Managed Agents beta automatically. One caution if this helper is reused: the hosted service refuses `self-hosted-files-2026-12-09`, so it belongs only on requests to your server.

Suggested revision:

```python
betas = ["managed-agents-2026-04-01", "self-hosted-files-2026-12-09"]

for file in client.beta.files.list(scope_id=session_id, betas=betas):
    if file.downloadable:
        with client.beta.files.with_streaming_response.download(
            file.id, betas=betas
        ) as content:
            content.stream_to_file(file.id)
        print(f"Saved {file.filename} as {file.id}")
```

The final line prints the original name beside the ID, which shows which saved file is which.